**Archiving a Claude Managed Agents session from a shell**

With a session ID in `SESSION_ID` and an API key in `ANTHROPIC_API_KEY`, one curl command archives the session on the Claude API:

```bash
curl https://api.anthropic.com/v1/sessions/$SESSION_ID/archive \
    -X POST \
    -H 'Content-Length: 0' \
    -H 'anthropic-version: 2026-10-21' \
    -H 'anthropic-beta: managed-agents-2026-04-01' \
    -H "Authorization: Bearer $ANTHROPIC_API_KEY"
```

No JSON payload is sent, so `-X POST` sets the method and `Content-Length: 0` states the empty body. The command targets Archive Session, an endpoint of the Managed Agents beta.